**`num_start_chunks` and `num_prev_chunks` in contextual retrieval**

`num_start_chunks` and `num_prev_chunks`, both set to 2, control how much context Claude receives in the Python pattern for large documents from Claude Academy's course on Claude with Google Cloud's Vertex AI. For every chunk, the loop gathers the opening chunks and the directly preceding ones, joins them with newlines, passes them to `add_context`, and stores the result through `retriever.add_document`. The functions `add_user_message`, `chat` and `text_from_message` are course helpers.

```python
def add_context(text_chunk, source_text):
    prompt = f"""
Write a short and succinct snippet of text to situate this chunk within the
overall source document for the purposes of improving search retrieval of the chunk.

Here is the original source document:
<document>
{source_text}
</document>

Here is the chunk we want to situate within the whole document:
<chunk>
{text_chunk}
</chunk>

Answer only with the succinct context and nothing else.
"""

    messages = []
    add_user_message(messages, prompt)
    result = chat(messages)

    return text_from_message(result) + "\n" + text_chunk


num_start_chunks = 2
num_prev_chunks = 2

for i, chunk in enumerate(chunks):
    context_parts = []

    context_parts.extend(chunks[: min(num_start_chunks, len(chunks))])

    start_idx = max(0, i - num_prev_chunks)
    context_parts.extend(chunks[start_idx:i])

    context = "\n".join(context_parts)

    contextualized_chunk = add_context(chunk, context)
    retriever.add_document({"content": contextualized_chunk})
```